**Q: If nobody ever touches our Security posture attestations again, do they just sit in storage? And is clearing one a sure way to remove it?**

They remain stored. An attestation, made on the Security posture page in claude.ai, records your organization's standing on a security control. Anthropic keeps its fields and its comment (the written answer saved with it) until someone clears the attestation or Anthropic deletes them along with your organization.

Clearing ends that storage, with one caveat: if an error occurs while someone clears or replaces an attestation, the comment might stay stored. Also, the Activity Feed can hold a separate record of who attested, and clearing does not delete that record.